**New to Claude Approvals here. Our payments API should need two reviewers, and one must come from the payments team. Could someone show a tidy policy for that?**

Name the reusable pieces under `locals` in `.claude/approvals.yml`, then copy them into the rule with `use`:

```yaml
# .claude/approvals.yml
version: 1
locals:
  payments_owner: { count: 1, from: [acme/payments, "!pr/authors"] }
  strict:
    verdict: { claude: comments, seats: [{ count: 2, from: humans }, "@payments_owner"] }
rules:
  - purpose: "The payments API takes two people, one of them a payments owner."
    paths: ["services/payments/api/**"]
    use: ["@strict"]
  - purpose: "Everything else takes two people."
    paths: ["**"]
    verdict: { claude: comments, seats: 2 }
```

The local `payments_owner` describes one person from `acme/payments`, with the pull request's known authors excluded by `"!pr/authors"`. The local `strict` holds a complete verdict that refers to it. Because the first rule writes `use: ["@strict"]`, changes under `services/payments/api/` take two people, one of them a payments owner.